**New to this. Who is the "data processor" when I use Claude through AWS?**

It depends on which product you use.

On Amazon Bedrock, AWS is the data processor. Anthropic does not retain inference inputs or outputs, and its Zero Data Retention (ZDR) program does not apply there.

On Claude Platform on AWS, Anthropic processes inference data as an independent data processor. ZDR follows the first-party Claude API policy and is available on request through your Anthropic account representative.

One rule spans both products. Covered Models, a group that includes Claude Opus 5.6, carry a data retention requirement, and that requirement applies on Amazon Bedrock as well as on Claude Platform on AWS.